Aligning technology with a nonprofit's mission starts at platform selection, where encryption and confidentiality requirements need serious attention; omit that step and whatever gets built afterward does not matter. One crisis support organization met the requirement by going with platforms "where the privacy story is end-to-end." Its CTO, William Bondurant of RAINN (the Rape, Abuse & Incest National Network), offered this as his second piece of advice for nonprofit leaders adopting AI for mission-critical work.